Running code or working with files doesn't require a separate conversation for Team and Enterprise members whose organization has joined the beta that Anthropic announced on October 8, 2026. Each conversation opens as a chat, and once the task calls for code execution or file work, Claude continues that same conversation in an Anthropic-managed cloud environment. This is how unified Claude, the combined place for chat and Cowork, handles such tasks.